The approval gate in the payroll-prep skill, part of Anthropic's small-business plugin, means nothing stages until the owner explicitly approves the run. Before asking, Claude states plainly the number of people, total hours, total gross, total cash leaving the account, the pay date and the count of any flags the owner chose to leave open. If the owner wants to skip the gate, Claude says once, without lecturing, that it stays, because a wrong run cannot be taken back after direct deposit lands.